**On-call runbook: requests stopped and spend is the suspect**

Use this runbook for services that call Claude Models on Google Cloud (Anthropic managed), where Anthropic runs the Claude API and Google Cloud handles access and billing.

**1. Identify which ceiling was hit.** Two kinds exist. The Start, Build, and Scale usage tiers each come with a monthly spend cap, and at that cap API usage pauses until the next month. A lower limit that someone in the organization configured makes requests return the spend limit error once it is reached.

**2. Open the Spend limits page.** In the Claude Console, `platform.claude.com/spending/spend-limits` displays the tier's cap and is where lower limits are set. Setting a limit requires at least one recipient for spend limit emails, and the Console prompts for one if none exists yet.

**3. See what was consumed.** The Console's **Usage** and **Cost** pages show the data. The Usage and Cost Analytics API (beta) returns it programmatically, and among the three predefined IAM roles only `roles/claude.admin` allows the usage and cost calls.

**4. Interpret the numbers correctly.** Spend is tallied at list prices, before discounts, so an organization with a discount reaches a ceiling while its discounted cost is lower. Counting can also lag by a few hours. During that gap requests may continue to succeed beyond the cap or limit, and the organization pays for them.

**5. Restore service.** If the tier's cap caused the pause, request higher limits to raise it or to regain access before the month ends. If a self-set limit is responsible, review it on the Spend limits page.